For reliability, a client that streams Zoom events over a WebSocket should reconnect on its own after the connection drops. One approach waits 5 seconds after the `close` event and then starts over:

```javascript
ws.on('close', () => {
  console.log('Connection lost. Reconnecting in 5 seconds...');
  setTimeout(connectWithReconnect, 5000);
});
```

These lines sit inside `connectWithReconnect()`, which first sets `ws` by calling `connectWebSocket()`, the helper that opens the Zoom connection. Both the recommendation and the sample function come from `setup-zoom-websockets`, a skill in the partner-built Zoom plugin for Claude.